**Attaching extra metadata to MCP interactions**

A client or server that wants to carry additional metadata in a Model Context Protocol (MCP) interaction puts it in a `_meta` field, as a record of string keys with values of unknown type. Two kinds of reservation limit the keys. Some names belong to MCP for protocol-level metadata, and an implementation MUST NOT assume anything about the values stored there. Other names may be reserved by a specific schema definition for metadata with a particular purpose. In the 2026-07-28 schema, this `Record<string, unknown>` type is called `MetaObject`.